**Am I right that the Claude for Financial Advisors CLA covers only the first thing I submit, and that Anthropic promises nothing back?**

Both parts are mistaken. The Individual Contributor License Agreement (CLA) v2.2 for Anthropic's Claude for Financial Advisors project applies to a contributor's contributions "(present and future)" submitted to Anthropic, so later submissions fall under the same terms. Anthropic also makes a commitment in return: it shall not use the contributions in a way that is contrary to the public benefit or inconsistent with its bylaws. The bylaws that count are those in effect at the time of the contribution.